**Comparing ways to join segments in a QuickDesign UGC video**

A multi-segment talking-avatar video made with the QuickDesign skill needs a starting image for every segment. The skill's UGC video pipeline, built on Seedance 2.0 reference-to-video (R2V), supports two approaches and rejects a third.

| Approach | Reference image | Document's estimate for a ~36 s, 3-act promo | Status |
|---|---|---|---|
| Angle-cut | Angle-shifted edits made with nano-banana-2 | 3 R2V calls + 2 image edits, about 1500 credits | Supported |
| Single-ref | The same original image | 3 R2V calls, no image edits, about 1450 credits | Supported |
| Last-frame-as-first-frame continuation | A frame extracted from the previous segment | None given | Rejected |

The rejection rests on picture quality. Extracting a frame as a PNG is a re-encode, which degrades color and sharpness. Seedance i2v, the image-to-video mode, then renders fresh video on top of that weakened frame, so the loss compounds. The pipeline's recommended substitute is an angle-shifted reference produced with nano-banana-2.

That substitute carries its own obligation. On hard angle changes nano-banana-2 occasionally drifts the face, so every angle-shifted image needs an identity check, and an edit that has drifted should be regenerated before it goes to Seedance 2.0.

For the supported approaches, the pipeline document claims visual coherence as an advantage over legacy text-to-speech and lipsync chains. It treats a shift in angle or framing as intentional cinematography: the cut feels like a director's choice, and the voice character remains one person from start to finish.